Two weeks before a pilot for forty engineers, a desktop support lead drafts a configuration that turns off everything the Claude app reports home, crash reports included. She figures fewer connections means a simpler launch.

That choice has a cost in Claude Desktop on third-party (3P). Setting `disableEssentialTelemetry` to `true` turns off essential telemetry (crash reports, error stack traces, and performance timings) and puts the organization into a manual support model. No crash or error reports from the fleet reach Anthropic. When something breaks, her team must collect application logs from each affected machine and send them to Anthropic directly in order to get help.

Anthropic recommends leaving essential telemetry enabled during initial rollout. For the pilot, she should keep `disableEssentialTelemetry` at `false`, which is the default, or have the response set it to `false` if the devices use a bootstrap server.